A toolbar button or a side panel can be added to the ONLYOFFICE Docs editors by an HTML/JS add-on that runs inside them and uses a `config.json`, an `index.html` and `window.Asc.plugin`. Guidance for these editor plugins, stated for v10.0.0, comes with the Claude marketplace plugin ONLYOFFICE Developer Tools in its `doceditor-plugins` skill.